**My understanding is that N26 uses Claude to support its financial crime analysts rather than replace them. Have I got that right?**

Yes, Anthropic's customer story about the bank N26 casts Claude as assisting the analysts. In financial crime analysis, Claude helps in three ways. It synthesizes customer data, it recommends actions, and it auto-drafts investigation reports. This is one of the uses N26 built after it started working with Claude in 2024, alongside chargeback handling and the processing of physical claim letters.